An IT helpdesk agent on the Claude API abandons many test tickets halfway, and the manager concludes that the model isn't capable enough. The developer suspects the surrounding code: the loop allows only a few steps, and the prompt template leaves out the ticket's earlier messages.

That surrounding code is the scaffold, and its limits look like capability gaps from outside. A missing tool, a tight step budget, a retry policy that gives up early and a template that drops context all lower an eval score in the same way a weaker model would. Where practical, the way to attribute results to the right layer is to vary one while holding the other fixed. The developer can keep the model and rerun with a larger step budget or the full ticket history, or keep the scaffold and change the model.